**I'm porting a Messages API integration to Claude Managed Agents and copied my request fields over, so `inference_geo` now sits next to `name` and `model` in the agent body. Anything wrong with that?**

Yes, it needs to move one level down. On the Messages API, `inference_geo`, the setting for which geography serves model requests, is a top-level request parameter. In Managed Agents it is always nested inside the `model` object and is never top-level. The agent object is flat for fields such as `name`, `system` and `tools`, but `inference_geo` isn't one of them:

```json
{
  "name": "Ported assistant",
  "model": {"id": "claude-opus-5-6", "inference_geo": "global"}
}
```

The same nesting applies to a per-session `model` override, where `inference_geo` goes inside the override's `model` object.